**Can I use the Opsera DevSecOps plugin for Claude without signing up for anything? I assumed it was self-contained once installed.**

No, it is not self-contained. The Opsera DevSecOps plugin, found in the Claude plugin marketplace, requires an Opsera account. It connects to Opsera's cloud platform via MCP (the Model Context Protocol, which links an AI application to outside tools and services). You don't have to pay to try it, because a free trial of the Opsera account is available. So plan on two things: installing the plugin, and having an Opsera account, trial or otherwise.